Every morning, a property manager named Dele opened Claude Cowork on his Pro plan, clicked through to the longer list of models, and picked Claude Haiku 4.5. In November 2026 he scrolled that list twice and assumed the entry was hidden somewhere.

It is not hidden. Since October 29, 2026, people on the Free, Pro, and Max plans cannot choose Claude Haiku 4.5 under "More models," the option in the model selector that shows additional models. This holds in chat, Claude Cowork, and Claude Design, including Claude Desktop and Claude Mobile. Claude Haiku 5.5 replaced it there, and if Haiku 4.5 was Dele's selected model, Claude already switched him over. The removal did not affect Haiku 4.5 in Claude Code, on Team and Enterprise plans, or on Claude Platform (API).